A hospital network's IT lead, Priya, manages phones with Microsoft Intune. Many nurses and schedulers work from their own iPhones and iPads, and they keep asking whether they can use Claude there. Priya wants a version that her team can manage the way it manages other work apps.

Claude for Intune fits this need. It is a managed version of Claude for iOS, built for organizations that manage mobile devices with Microsoft Intune, including those that let employees work from personal iPhones and iPads. It requires an Enterprise plan.

Priya has to be precise when she tells staff what to install. Claude for Intune is a separate app from the standard Claude app, and the App Store lists both. The managed one appears there under the name "Claude Intune", so that is the name her announcement should give.